**Breakout room user updates and main-session broadcasts in the Zoom Video SDK for Windows**

To receive a message broadcast from the main session, a Windows app using the Zoom Video SDK overrides a method in its `IZoomVideoSDKDelegate` class that delivers `sMessage` and `sUserName`: `onBroadcastMessageFromMainSession`. To react when the users in a breakout room, which the SDK calls a subsession, are updated, the app overrides a second method that delivers a `pSubSessionKit` pointer: `onSubSessionUsersUpdate`.

```cpp
void onBroadcastMessageFromMainSession(const zchar_t* sMessage,
                                       const zchar_t* sUserName) override {}
void onSubSessionUsersUpdate(ISubSessionKit* pSubSessionKit) override {}
```